Leadership may ask for a headcount snapshot, or an HR analyst may need turnover trends broken out by team. Someone else might be preparing diversity representation metrics or assessing span of control and flight risk across an organization. Anthropic's human-resources plugin, published in the knowledge-work-plugins GitHub repository, directs all of these tasks to a single skill named people-report.